**Making every self-hosted runner check out to the same place**

An operator with several runners in one Claude Code self-hosted environment needs them all to derive the same checkout path. A runner is the process you deploy in your network to run cloud sessions, and self-hosted environments are a public beta for Team and Enterprise plans. A directory named after the machine's hostname or instance ID breaks that agreement, and a value left to its default is also best avoided. The settings to hold identical across the environment, and to pass explicitly as the Kubernetes and Docker Compose recipes do, are `--base-dir` and `--capacity`.